An engineer on a Ruby property-listing service is handed a new credential for a nightly job that writes apartment blurbs with Claude. The colleague who created it mentions that it belongs to a service account and covers the whole organization. The engineer needs to know whether anything besides the key has to accompany the requests.

One more value is needed. When the API key used with the Anthropic Ruby SDK is a personal key or a service account key scoped to the organization, the workspace ID has to be set in a request header named `anthropic-workspace-id`. That header selects the workspace for the Claude API request, and the Ruby SDK has a per-request option for selecting it. Since the listing job's key is an organization-scoped service account key, the engineer sends the workspace ID in `anthropic-workspace-id` with the job's requests.